The supervisor at a commercial cleaning company has a new team lead starting on Thursday and only a little spare time this week. She wants to know which preparation task matters most.

The onboarding reference of the hiring-screener skill, part of Anthropic's Small Business plugin, names one: "Confirm access works the day before, not on the morning." The access to check is email, keys, alarm code and vehicle. The reference calls this the single highest-value item on the onboarding checklist. It also says that a bad first day is the most common cause of a hire not sticking, and that the failure is almost always broken access combined with nobody knowing what the hire should be doing.

For a Thursday start, the supervisor tests the email login, keys, alarm code and vehicle on Wednesday.